# Decision guide: does this Claude Desktop change call for action in my organization?

Several changes in Claude Desktop v6.28899.2 (2026-11-19) and v6.28899.6 (2026-11-20) held only under certain conditions. An administrator could sort them with five questions.

1. **Do you install Claude Code on SSH hosts yourself, or serve it from your own mirror?** If so, version 2.1.330 had to be in place before computers took v6.28899.6, which bundled it. Otherwise updated computers were unable to start SSH sessions there, and running sessions might be unreachable.
2. **Is yours a third-party (3P) deployment on Amazon Bedrock?** Then v6.28899.6 gave people `/resume` in a new SSH session. It continued a Bedrock-only Claude Code terminal session from the host and copied that session to the local computer.
3. **Do Cowork's file tools run on people's macOS or Linux computers, as in third-party deployments?** After v6.28899.6, connected folders stayed closed while the app couldn't open a folder that it has to check, and in such setups tasks with a connected folder didn't start. The fix began with the folder named in the error.
4. **Does your organization have zero data retention for Claude Code?** From v6.28899.2, the built-in browser kept Claude from using claude.ai or artifact pages in Code sessions. This didn't apply to third-party deployments.
5. **Do you rely on the managed `allowedMcpServers` or `deniedMcpServers` keys for MCP servers under Settings > Developer?** Version 6.28899.2 restored their pre-6.6395.0 scope, so in Chat and Cowork they skipped those servers and stopped ones ran again. Setting `desktopMcpServersListScope` to `all`, alongside those keys, applied them there.